# Checklist: moving Claude Code sessions onto an LLM gateway

Setting `ANTHROPIC_BASE_URL` changes where Claude Code sends requests, for example to an LLM gateway or another proxy. Work through these items on context size before switching a team over.

- **List the window each model will get.** For any model it recognizes, Claude Code applies the same context window as on the Anthropic API. Sonnet 5 and later, for instance, default to 1M tokens and keep that behind the gateway with no `[1m]` variant. Opus 4.6 depends on its `[1m]` variant for 1M and has 200K without it.

- **Ask the gateway owner about size limits.** Claude Code has no way to detect a lower limit set by the gateway or by the server behind it.

- **If requests above 200K tokens are rejected, set the compaction point.** Put this in the environment that starts Claude Code, and sessions on all models will compact the conversation at that boundary:

  ```bash
  export CLAUDE_CODE_AUTO_COMPACT_WINDOW=200000
  ```

- **Do not count on Claude Code to gate `[1m]` variants.** Plan requirements are checked only on direct Anthropic API connections. With a gateway URL and a saved claude.ai login as the active credential, usage credits go unchecked, `/model` keeps offering the `[1m]` options, and the gateway accepts or refuses the request.

- **Note installed versions.** Releases before v2.1.229 behaved differently in that same configuration: they rejected `/model sonnet[1m]` when usage credits on the account couldn't be confirmed.